**Q: I'm writing my first skill.md for Claude and I'm stuck on the name. Is it optional? Can I put a long sentence there explaining the whole thing?**

The `name` field is required, and it tops out at 64 characters. It's meant to be a human-friendly name for the skill, placed in the YAML frontmatter (the metadata block) at the start of skill.md:

```yaml
name: Brand Guidelines
```

Your longer explanation belongs in the other required field, `description`, which says what the skill does and when to use it. That one allows up to 1,024 characters, and Claude relies on it to determine when to invoke the skill.